**Q: How do I add my own sample script to anthropic-sdk-ruby and try it out?**

Put it in the `examples/` directory. In the repository for the Anthropic SDK for Ruby, most code comes from a generator, but the generator does not modify files in `examples/`, so you can edit them or add new ones freely. CONTRIBUTING.md shows an example script opening with these lines:

```ruby
#!/usr/bin/env ruby
# frozen_string_literal: true

require_relative "../lib/anthropic"

# ...
```

Once the file is written, mark it as executable with `chmod` and then run it against your API with `ruby`, replacing `<your-example>` with your file's name:

```bash
$ chmod +x './examples/<your-example>.rb'

# run the example against your api
$ ruby './examples/<your-example>.rb'
```